Stored beside every case study in a business-school tutoring product is a number recording its size, measured long ago on an earlier Claude model. The team is now switching to Claude 4.7 and plans to reuse that column unchanged when deciding how many cases fit in one request.

Those numbers will run low. They count tokens, the units into which Claude encodes text, and Claude 4.7 and later models, along with Claude Mythos Preview, use a newer tokenizer. It produces approximately 30 percent more tokens for the same text than earlier models do. A case recorded at 10,000 tokens would come to roughly 13,000.

Because 30 percent is approximate, multiplying the column gives only an estimate. The developer reruns token counting on each case study with the model the product is moving to and replaces the stored values with those exact counts.